**Microsoft Entra ID for the `foundry` provider**

Microsoft Entra ID authenticates a self-hosted Claude Managed Agents server to Microsoft Foundry when `ANTHROPIC_FOUNDRY_API_KEY` is left unset. The server then gets a token for a service principal, a workload identity on Azure Kubernetes Service, or a managed identity. A service principal needs `AZURE_TENANT_ID`, `AZURE_CLIENT_ID`, and `AZURE_CLIENT_SECRET`. The identity must hold an Azure role on the Foundry resource that allows calls to its model deployments.